**Finding an HTTP hook's URL in Claude Code audit data**

A reviewer who turned on tool detail logging with `OTEL_LOG_TOOL_DETAILS=1` and searches Claude Code's OpenTelemetry export for the URL that an HTTP hook calls won't find it with that setting alone. Claude Code puts hook configuration in one field only, and populating that field takes detailed beta tracing in addition to the tool detail variable. The field to look for is `hook_definitions`.